Claude has generated a planting-schedule file for an orchard-management app, and the growers want a copy in their season folder. The app is written in Ruby and holds the file's ID in `file_id`.

The Claude Files API supplies the contents through the Anthropic Ruby SDK: `client.files.download(file_id).read` returns them, and `File.binwrite` puts them on disk.

```ruby
path = "seasons/planting_schedule.csv"
File.binwrite(path, client.files.download(file_id).read)
```

The value of `path` comes from the app's own code. It should be chosen that way, instead of being taken from the name that the generated file carries, so the orchard app sets both the folder and the file name itself. Because the Files API is out of beta, the download needs no beta header, provided that the SDK is version 1.64.0 or later.